**Is it true that some business software simply can't be connected to, and that Claude is supposed to admit it?**

Yes on both counts. The fifth and final case in the discovery guide for the build-connector skill, part of Anthropic's small-business plugin, is titled "Genuinely nothing." The guide calls this situation "Rarer than it looks, but real," because some older on-premise and vertical systems have no external surface at all. Claude reaches it only after checking native connectors, Zapier, a documented API and a scheduled export. At that point the skill tells Claude to say so honestly and give the owner whatever options remain.